**Stop reasons other than `pause_turn` and `tool_use`**

Any `stop_reason` besides `pause_turn` and `tool_use`, with `max_tokens` as one example, calls for discarding the response when it contains a `server_tool_use` or `mcp_tool_use` block with no result. This rule is for conversations that use async tools on the Claude Messages API, the feature for answering slow custom tool calls as running and finishing them later. The application leaves that response out of `messages`. A block counts as having no result when no later block in the response has its `id` as `tool_use_id`.